**Q: Claude keeps calling my MCP server's tools in the wrong order, and the rule doesn't belong in any one tool's description. Where should it go?**

Put it in the server's `instructions` string. According to the server-capabilities reference of the `build-mcp-server` skill (in Anthropic's `mcp-server-dev` plugin), `instructions` is one line of config that lands directly in Claude's system prompt, and it is meant for tool-use hints that don't fit in individual tool descriptions. An ordering rule across two tools is the example given:

```python
mcp = FastMCP("my-server", instructions="Always call search_items before get_item — IDs aren't guessable.")
```

The reference calls this "the highest-leverage one-liner in the spec" and says that if Claude keeps misusing a server's tools, the fix belongs there.